**I've been connecting Claude Code to Asana through `https://mcp.asana.com/sse`. That's still the recommended endpoint, right?**

No. That address belongs to Asana's V1 beta MCP server. The README for the Asana plugin in `anthropics/claude-plugins-official` describes that server as deprecated and gives its shutdown date as Wednesday 5 August 2026. The plugin connects to Asana's V2 MCP server instead, at `https://mcp.asana.com/v2/mcp`. Migrating takes more than swapping the URL, because V2 requires each user to bring their own Asana OAuth app. Running `/asana-setup` inside Claude Code prints the steps for connecting to V2.